**Archil shared mode**

Shared mode is the way Archil lets many sandboxes read one disk at the same time. A shared mount is read-only until a path is checked out, and `archil checkout` grants one client exclusive write access to that path. The Archil EDGAR demo in anthropics/claude-quickstarts relies on this, with each session checking out nothing except its own report directory:

```sh
archil checkout reports/<session>
```

As a result, the analyst agents never block one another and cannot overwrite the SEC data or another analyst's report.